# How to upgrade a Claude Code self-hosted runner through 2.1.353 and 2.1.354

Two December 2026 releases of Claude Code changed the self-hosted runner. Work through these steps when you upgrade.

**1. Set both default models.** Version 2.1.354 (December 21, 2026) changed the runner's default Opus and Sonnet. Without access or quota for the new defaults, sessions can fail, hang or switch model. Set `ANTHROPIC_DEFAULT_OPUS_MODEL` and `ANTHROPIC_DEFAULT_SONNET_MODEL`, both of them, to models you can use.

**2. Handle sessions that name a model.** Those two variables don't cover a session that is sent `claude-opus-5-6` by name. If your gateway lacks that model, add it, or put a fallback in the runner's settings:

```json
{
  "fallbackModel": ["claude-opus-5-5"]
}
```

**3. Update alerts.** The same release rewrote the error for a refused repository setting so that it names the file and the entry. Alerts written against the old wording need updating; have them look for this text:

```
[runner:session] repo-committed
```

**4. Consider hiding the session token.** Version 2.1.353 (December 18, 2026) added the runner flag `--hide-token-from-sandbox`. With it, commands in the Bash sandbox receive a stand-in rather than the session token. The flag is not available on Windows.

**5. Check whether you need Claude Tag.** Version 2.1.353 also added support for Claude Tag configurations on self-hosted environments, through `claude self-hosted-agent-proxy`. That support shipped as a public beta on Linux.

To confirm which version is installed, run `claude --version`.